**Why one Claude API call is not enough with tools**

When an application gives Claude tools (functions it runs on Claude's behalf), a reply from the Claude API can be a request to run one of them instead of a finished answer. The sign that the answer for the user has arrived is that Claude asks for no more tools. An application therefore has to call Claude again and again until the requests stop, and that repeated structure is the multi-turn conversation loop.